**Default-deny egress for Claude Code self-hosted environments**

Default-deny egress is the network posture for the runner and session containers of a Claude Code self-hosted environment, a public beta on Team and Enterprise plans. Place those containers in a network segment or namespace that permits outbound traffic to three groups only: the hosts the runner requires (such as `api.anthropic.com` on port 443, plus any conditional hosts your configuration uses), your git host, and the specific internal services that sessions must reach. If the fleet sits behind a self-hosted Agent Proxy, the runner egress rule takes the place of that allowed-host list.